When did this colleague join the group, and which email address belongs to that opaque ID? Mei, a research coordinator at a university lab, asks the lab's systems administrator both questions while tidying a team roster.

The administrator manages memberships with the Anthropic Terraform provider, which is in public beta, and its `anthropic_rbac_group_member` resource already carries the answers. The resource represents a User's membership in an RBAC Group and exposes three read-only attributes, all Strings:

- `created_at` is an RFC 3339 timestamp of when the User was added to the RBAC Group.
- `email` is the email of the User.
- `id` is the ID of the User.

These three are read from the resource and are not set in configuration. Mei's date comes from `created_at`, and the address comes from `email`.